Claude Fable 5.2 is an active model on the Claude API, called with the model ID `claude-fable-5-2`. It has a 1M context window and a 128K maximum output. Four phrasings resolve to this ID: the bare word "fable", the versioned name "fable 5.2", and the descriptions "most capable model" and "most powerful". The string has to be written exactly, because a guessed or constructed model ID causes an API error.